An answer that appears blank in a chatbot is not always a real empty answer: Claude may have declined, or the reply may have hit the token limit. A Model Context Protocol (MCP) client that calls the Messages API tells these cases apart by reading the reason reported on the response. The 2026-07-28 Python MCP client tutorial tests for `refusal`, then `max_tokens`, then `tool_use`, and treats whatever else arrives, most often `end_turn`, as finished. All of these values come from `response.stop_reason`.

```python
if response.stop_reason == "refusal":
    ...
if response.stop_reason == "max_tokens":
    ...
if response.stop_reason != "tool_use":
    ...  # complete reply, usually end_turn
```